# Questions and answers: controlling tool calls and agents on Claude Platform

**How do I approve each custom tool call in Claude Managed Agents myself?**
Give the custom tool the `always_ask` permission policy. Policies for custom tools arrived on December 9, 2026.

**What if I want the server to make the check?**
Choose `auto`, which has the server check each call. With either policy, your application should execute only the calls that are allowed.

**Can I stop a whole agent in self-hosted Claude Managed Agents?**
You can pause it. One request interrupts the agent's running sessions, and new work is refused until you unpause the agent. Some work can still continue while the pause is in effect.

**Does a self-hosted agent need my token to reach a protected MCP server?**
Workload authorization grants offer another way. They are in beta for self-hosted Claude Managed Agents as part of agent identity. Your server obtains an OAuth access token per agent in place of a token that you supply, which lets agents call MCP servers protected by an authorization server.

**On the Messages API, does a slow tool have to hold up the conversation?**
Async tools avoid that on the platforms and models that support them. Reply to the call immediately with a `tool_result` block that has `status` set to `"running"`, and send the result when the tool finishes. Claude continues working in the meantime.

**What does Claude do once only that result is missing?**
On a model that supports async tools, Claude calls the wait tool when it has nothing else to do or say until a result arrives. You make that tool available by declaring it in `tools`.